`zcc-generate-logout-otp`, a skill in the Zscaler plugin for Claude, generates a One-Time Logout Password (OTP) for a user of Zscaler Client Connector (ZCC). It walks the admin through a sequence that starts from a user identifier, which can be an email or a device name. From there it proceeds to device lookup, then confirmation, and then OTP retrieval.